`last_sync_ended_at` is an RFC 3339 timestamp on plugin marketplace objects in the Plugins API for Claude Enterprise organizations. It gives the time at which the most recent synchronization attempt to finish did so, whatever the outcome. For a repository marketplace on which no synchronization has run yet, it holds the marketplace's creation time instead. The field is null when the marketplace is not synchronized from a repository.